**Q: Suppose a Claude Managed Agents tool call asked for permission while my Ruby listener was down. I figure I can ignore it, since anything in the past event list is already dealt with?**

A: That assumption fails for paused calls. When you reconnect, go through the history from the beta `client.beta.sessions.events.list(session.id)` call and look for tool-use events with `evaluated_permission == :ask`. Any of them that has neither a confirmation nor a result still needs a `user.tool_confirmation`, just like calls that pause later on the live stream.

```ruby
# past is the unanswered tool-use event found in the history
client.beta.sessions.events.send_(
  session.id,
  events: [{
    type: "user.tool_confirmation",
    tool_use_id: past.id,
    result: "deny" # or "allow"
  }]
)
```

Choose the result by asking a person or applying your own rule. Deny when the run is unattended, and never allow everything.